**A 400 when polling remote sessions by activity**

Adding `user_ids[]`, `project_ids[]` or a `created_at` range to an activity poll of Claude Enterprise remote sessions makes the Claude Compliance API return a 400. So does sending `updated_at.gte` while leaving the list in its default `created_at` order. Activity-time filters require `order_by=updated_at` on `GET /v1/compliance/apps/sessions/remote`, and the sole additional filter permitted there is `organization_ids[]`. Plan polling frequency with care for limits too, because these calls have a dedicated rate limit.